A computer science student is building a command-line Model Context Protocol (MCP) client. When a server asks a question, her client sends the user's answers back under a label she made up, `answers`, and leaves out the tool's arguments because the server "already saw them".

Both habits differ from how elicitation, a server's request for user input, works in MCP protocol version 2026-07-28. Each answer in `inputResponses` goes under the same key as the server's request in `inputRequests`. The retry also repeats the original tool `name` and `arguments`. If the server asked under `bookingConfirmation`, the retried `tools/call` has these `params` (`_meta` omitted):

```json
{
  "name": "bookVacation",
  "arguments": {
    "outboundFlight": "EX101",
    "returnFlight": "EX102",
    "hotelId": "beachfront-hotel"
  },
  "inputResponses": {
    "bookingConfirmation": {
      "action": "accept",
      "content": {
        "confirmBooking": true,
        "seatPreference": "window"
      }
    }
  },
  "requestState": "opaque-string-from-the-server"
}
```

The retry uses a new `id` and echoes any `requestState` exactly as the server sent it.